`--opt-in disabled`, passed to `aws bedrock put-trusted-access-program-project-enrollment`, turns off Enterprise Frontier Safeguards (EFS) for an end customer's Amazon Bedrock project. A platform uses it when the customer leaves EFS or loses approval, as the second of two steps: the customer's requests are first switched to naming no project. Afterward, requests that still name the project can fail with a 400 error. Without EFS, Amazon stores and reviews the customer's retained requests.

```bash
aws bedrock put-trusted-access-program-project-enrollment \
  --program-identifier anthropic-efs \
  --project-identifier "$PROJECT_ID" \
  --opt-in disabled \
  --region us-east-1
```